Real classroom examples went into the Claude Academy course AI Fluency for K-12 Educators, along with pedagogical expertise applied so that the content matches the way educators actually teach and learn. Both contributions came from Anthropic's partner on the course, Teach For America, whose role in shaping it was central.